After a week of testing a Model Context Protocol (MCP) integration, a QA engineer called Dmitri has three findings in his notebook: a sentence in the specification that can be read two ways, a crash in an SDK, and something that looks like a security hole. He was about to file them together in one public ticket. The MCP project routes each one differently. The vulnerability is reported in private, so it stays out of any public issue. The ambiguous sentence counts as unclear text, and bugs, typos or unclear text in the specification or docs go in an issue on the specification repository, at github.com/modelcontextprotocol/modelcontextprotocol/issues/new/choose. The crash concerns an SDK, and a problem with an SDK or tool is opened as an issue in that SDK's or tool's own repository.